**So my Zoom Video SDK recording on Windows plays back as pure silence. Any idea where I should look?**

Look at who was talking and who was muted. The Zoom plugin's raw audio capture guide, in Anthropic's knowledge-work-plugins repository, gives the cause of silent audio as no one speaking or all participants being muted. Its fix is to check `onUserAudioStatusChanged` for mute status.

The guide treats this as a different issue from receiving no audio callbacks at all. That one comes from audio not being connected, and it is fixed by calling `sdk->getAudioHelper()->startAudio();` inside `onSessionJoin()`.